**Multi-workspace credentials and the 8192-character refresh token limit in C#**

For credentials that span several workspaces, the Anthropic C# SDK gained a request option named `workspace_id`. The same release let vault refresh tokens in Managed Agents run up to 8192 characters, a higher limit than before, and gave organization compliance settings state its own named types. All three changes arrived on 2026-09-04 in version 12.46.0.